**Writing up an effort comparison for Claude. Total cost says one setting wins, but its cache reads were much higher. Can I report the total?**

Not as the headline. When the cache meters differ materially between `output_config.effort` settings in a Claude API sweep, input-side cost isn't comparable between them: part of the gap reflects cache hits and not effort. First check that you ran each level in a separate session and completed all sample requests at one setting, in a stable order, before the next. If the meters still diverge after that, say so in the write-up and weight your conclusion toward output-side cost.